An endpoint that received notifications from the hosted Claude Managed Agents service goes quiet once the application moves to a self-hosted server. Nothing is misconfigured: webhook notifications are a feature that self-hosted Claude Managed Agents doesn't have. Replace logic that depended on them by following each session on the event stream, and set up your workers so that they find new work by polling.